**Two sessions, same environment: shared files?**

*I wrote a file in one Managed Agents session and expected the next session to find it, since both use the same environment ID. Also, does the environment expire?*

The second session won't see the file. In Claude Managed Agents (beta), an environment is the sandbox configuration, and every session started from it receives a sandbox instance of its own, which in a cloud environment is a fresh Linux container. Referencing the same environment from several sessions shares the configuration, while filesystem state stays separate for each session.

As for expiry, an environment lasts until you archive or delete it. You create it once and keep passing its ID whenever you start a session.